**If the API says `found`, is that the authoritative label set for the file?**

*I'd like to treat it as ground truth in my report.*

Treat it as what Anthropic found in the uploaded file, with limits. In the Claude Compliance API, a `purview_sensitivity_labels` object with `type` set to `found` lists up to 16 Microsoft Purview sensitivity labels in `labels`. That array can be incomplete, and it can be empty.

Where the values come from matters too. Anthropic reads them from the file itself, so anyone able to edit the file could have changed or removed them before uploading it. Your report should describe them as labels read from the file at upload. The feature is in beta for Claude Enterprise organizations.